**File ownership after a data copy in Claude Desktop on 3P**

File ownership is a requirement of the copy method for moving Claude Desktop on third-party (3P) data. In that method, an administrator copies a user's application-data directory and related folders from the old device to the same paths on the new one. The copied files must be owned by the user. When that user reports missing chats, tasks, Code sessions, or projects after the copy, ownership is one of the items for the administrator to verify.